A developer inherits a project whose Claude client overrides `base_url`, and nobody has said what answers at that address. It could be the real Claude API, or a proxy or gateway that refuses fields it does not accept. Until the upstream is confirmed to be the real API, the tools in that project should keep the default behavior, in which each tool-input parameter is buffered and validated before it streams. In practice that means omitting `eager_input_streaming`, the tool field that turns the buffering off, and setting it once the confirmation arrives.